Renata's platform team released a new version of a Claude Code plugin that now relies on one more plugin. She wants to know whether engineers who update will get the newcomer too, or whether she has to send a second instruction.

On Claude Code v2.1.319 or later, updating the dependent plugin also installs a missing declared dependency. Engineers can run the update from a shell:

```bash
claude plugin update backend-standard
```

Choosing **Update now** in `/plugin` has the same effect. The exception is a setup where non-essential traffic is turned off; there the update doesn't install the missing dependency.

An update also never installs a dependency with a `command` source and never runs a dependency's `headersHelper`, so Renata tells engineers to install any such dependency themselves.